A former sales director left a staffing agency, kept a company laptop, and has been calling the agency's clients. The agency's employment counsel needs to write to him and may still want to settle it quietly.

When no seed doc (the team's own example letter) exists, the `/demand-draft` skill in the litigation-legal plugin of Anthropic's claude-for-legal repository supplies an employment separation demand skeleton:

1. Parties and relationship context: the ex-employee and dates of employment.
2. The post-employment obligations breached (confidentiality, non-solicit, non-compete, IP assignment), citing the agreement.
3. The specific conduct alleged.
4. Demand: cease, return property/IP, confirm compliance, and reinforce non-disparagement if applicable.
5. Consequences: litigation, injunctive relief, and fee-shifting if it is in the agreement.
6. An offer of informal resolution, if strategically appropriate.
7. Preservation demand.
8. Signature block.

Item 6 is conditional, so counsel's letter includes the offer only if it suits the strategy.